# Decision Guide: Common Zoom Probe SDK Questions

The answers below come from the Probe SDK validation and drift notes in the partner-built Zoom plugin for Claude, which were checked against the `zoom/probesdk-web` sample.

**Do you need a narrow check or a full network probe?**
The plugin's validation confirmed that the Zoom Probe SDK separates the two explicitly. For a targeted check, the methods are `diagnoseAudio` and `diagnoseVideo`. For the comprehensive network probe, the method is `startToDiagnose`.

**Which field names should your code expect in a diagnostic report?**
Two sets of names are in circulation. Zoom's Probe SDK docs show `basicInfo` and `supportedFeatures`, while the README of `zoom/probesdk-web` also mentions `basicInfoEntries` and `featureEntries`. The notes label this report shape drift and recommend an adapter layer for diagnostic report fields, meaning a piece of your own code that sits between the SDK's report and the rest of the app.

**Will a `connectTimeout` default in one snippet match the others?**
It may not. The notes found that code snippets in the docs and code snippets in the sample show different defaults for `connectTimeout`, a finding they call timeout example variance. A value seen in one place can therefore disagree with the value seen in the other.

**Where should browser coverage be tracked, and how often is it refreshed?**
The recommendation is for developers to keep the browser matrix, their table of tracked browsers, in their own QA (quality assurance) docs. The suggested update cadence is quarterly.